**Hi all! I'm moving a nightly summarization job from regular Messages API calls to the Message Batches API. Do we keep the same Access Transparency coverage?**

No. Access Transparency, which records human access to your content by Anthropic personnel as `anthropic_access` events on the Compliance API Activity Feed, does not cover the Message Batches API or the Files API. That matches zero data retention (ZDR), which also leaves those two APIs out.

Your current calls are covered: for the Claude API at `api.anthropic.com`, coverage includes prompts, completions, and data directly embedded in the API inputs. Claude Code used with an API key is covered as well, because its traffic counts as Claude API traffic.